The assistant turn in a Claude API tool-use loop with extended thinking is the entire `response.content`, and it belongs in the conversation history whole. On Claude Sonnet 5.5, thinking blocks are signed and bound to the conversation so far. The thinking, text and `tool_use` blocks (and any `redacted_thinking` blocks) therefore must stay in their original order and go back exactly as received. In the Anthropic Python SDK, where `full_conversation` is the list of messages:

```python
full_conversation.append({"role": "assistant", "content": response.content})
```